**The first question before any setup guide**

A greenhouse-equipment wholesaler asks its only developer to "take over our Claude account." She collects setup guides, but they describe different roles, different keys and different settings pages, and she can't tell which ones are meant for her.

She needs to know the organization type first, because it determines which admin material applies. There are two types:

- A **Claude Console organization** is for building with the Claude API. It is managed in the Claude Console at platform.claude.com/settings/organization.
- A **Claude Enterprise organization** is for using Claude apps such as claude.ai. It is managed from Organization settings at claude.ai/admin-settings.

The wholesaler's use of Claude is an order-parsing service that calls the Claude API. That makes it a Claude Console organization, so she follows the Console material and works at platform.claude.com/settings/organization.